A shipping-label agent starts each run by trading a client secret for a session token through an OAuth client-credentials grant. The secret is an `environment_variable` credential in a Claude Managed Agents vault, so the developer assumed that nothing usable could reach the sandbox. Then the token turned up in the agent's command output.

Vault substitution is outbound only. The sandbox's placeholder is replaced with the real secret as a request leaves, but responses come back unredacted. The client secret stayed hidden, while the token issued in exchange arrived in the sandbox in readable form.

The safe pattern moves the exchange out of the sandbox. The developer's own application performs the grant and stores the resulting token in the vault, as the `secret_value` of an `environment_variable` credential created with `client.beta.vaults.credentials.create(...)`. The agent then calls the carrier's API with a placeholder for the token. Secret values can be updated, so the application can replace the token later.